**Too few drops or too many: both halt measurement**

A thinking block that survives a deliberate history edit and a thinking block that vanishes from untouched history are opposite symptoms. The first says the Claude API's preserved-thinking check, which compares each block with the conversation that produced it, is inactive for that request. The second says a layer between sender and API is changing earlier turns. Neither situation allows measurement to continue. The edited replay and the honest replay in the self-test of the Python script `drop_block_probe.py` reveal these two faults respectively.